`TTL` is the field of `anthropic.CacheControlEphemeralParam` that sets how long a Claude API prompt cache entry should last, its time to live. In the Claude Go SDK, assigning it `anthropic.CacheControlEphemeralTTLTTL1h` requests 1 hour in place of the 5-minute default. The doubled "TTL" in that constant is its real spelling and must be typed as shown.

```go
CacheControl: anthropic.CacheControlEphemeralParam{TTL: anthropic.CacheControlEphemeralTTLTTL1h},
```